Sam, an office manager, has been handed the address `https://rooms.example.com/mcp` by the company's developers, with a note that it lets Claude book meeting rooms. He doesn't know where in the Claude app to paste it.

The Claude app's name for an MCP server added by URL is a custom connector. To add one, open the Plugins page, select Add, then Add custom connector, and enter the URL.

On Team and Enterprise plans, the steps differ. An Owner of the organization enters the URL instead, in the organization settings under Connectors. Each person then connects to the MCP server once, from their own list of connectors, and signs in. If Sam's company is on one of those plans, the URL goes to an Owner. After connecting, staff can book rooms by asking Claude in a chat.